`skills="all"` is one of two replacements for wildcard skill names in the Claude Agent SDK for Python; the other is a `Skill(...)` rule in `allowed_tools`. The migration became necessary with version 0.2.129, whose breaking change made wildcards in `ClaudeAgentOptions.skills` raise `ValueError` at connect time. Both `skills=["plugin:*"]` and `skills=["*"]` were affected.

```python
# Rejected from 0.2.129
options = ClaudeAgentOptions(skills=["*"])

# Replacement that enables every discovered skill
options = ClaudeAgentOptions(skills="all")
```